FedRAMP High is a deciding requirement when choosing how to use Claude through AWS. So is a rule that AWS be the sole data processor, and so is a need for AWS to operate Claude. Claude Platform on AWS is run by Anthropic, so an organization holding any of these requirements should use Claude in Amazon Bedrock, where everything runs on AWS-controlled infrastructure and AWS is the operating party.